**For an architecture review, I've listed "self-hosted sandbox" and "MCP tunnel" as one checkbox for Claude Managed Agents. A colleague says that's wrong. Who's right?**

Your colleague is. In Claude Managed Agents (beta), these are two independent decisions. A self-hosted sandbox determines where the agent's code runs: a worker process on your infrastructure executes the tool calls instead of an Anthropic-managed cloud sandbox. An MCP tunnel determines how Anthropic reaches MCP servers inside your network.

Split the checkbox in two, because either feature works without the other. A session in Anthropic's cloud sandboxes can use a tunnel to reach a private MCP server with no self-hosting involved. A self-hosted session can use public MCP servers and have no tunnel at all.